In the code for a crossword-hint generator, no request says how hard the model should work; the original author simply left that out. A new maintainer is about to compare settings and models, and assumes that leaving it blank gives the same baseline everywhere.

That assumption doesn't hold on the Claude API. Effort, the setting for how many tokens a model spends on thinking, text and tool calls, has defaults that differ between Claude models. Code should set effort explicitly, so that the level in use is a known one whichever model runs.

The maintainer's test list has a limit as well. Sweep only the effort levels that the model accepts together with the `thinking` setting that the code sends. Within that accepted set, include levels above the default as well as below, and count what a higher level adds per task against the cost limit.